**Suggestion categories in the document-critique template**

The document-critique template in Anthropic's playground plugin tags every review suggestion with a category. Five values are listed: clarity, completeness, performance, accessibility and ux. The tag is stored in the `category` field of the suggestion object. In the template's sample, the suggestion "The description is too long. Consider shortening." is tagged clarity:

```javascript
category: "clarity",  // clarity, completeness, performance, accessibility, ux
```